Marisol maintains build scripts on an office Windows machine that has only PowerShell 5.1 installed. Her team's log parser expects UTF-8, so whenever she has Claude Code send a command's output to a file, she opens the file afterward and re-saves it in that encoding by hand, just in case.

She can drop that step. Claude Code's PowerShell tool, a preview feature that lets Claude run PowerShell commands natively, looks for `pwsh.exe` (PowerShell 7+) on Windows and falls back to `powershell.exe` (PowerShell 5.1). When the tool is running on PowerShell 5.1, both redirection operators produce UTF-8 files. A report that Claude writes with `>` and a log line that it adds with `>>` each land on disk as UTF-8, ready for her parser.